**I've maintained mainframe systems for years. What does Anthropic's "Claude Code in Financial Services" webinar cover for people dealing with old code?**

Legacy code modernization is one of the webinar's listed learning topics, and it addresses two subjects: COBOL-to-cloud migrations and mainframe modernization. Anthropic says the session, whose full title is "Claude Code in Financial Services: From Analyzing Data to Modernizing Legacy Systems," gives practical approaches to both. COBOL also appears among the live demonstrations, which include migrating legacy COBOL systems to the cloud. You can watch the webinar on demand, and its presenters are Anthropic's technical leaders and internal finance team.